**Two download routes for Claude batch results, one conditional**

Once a Message Batch has finished processing, its output can be fetched in two places. One is the Console, though whether you can download there depends on your organization's permissions. The other is an address carried on the Message Batch itself, the object that the Claude Message Batches API returns when you retrieve the batch. Look for that address in the property named `results_url`.